To select a particular Claude Opus version older than the default `claude-opus-5-6`, a Claude API request needs that version's exact identifier. For "opus 4.6" the string is `claude-opus-4-6`, for "opus 4.7" it is `claude-opus-4-7`, and for "opus 4.8" it is `claude-opus-4-8`. A request for "opus 5" takes `claude-opus-5`, while "opus 5.5" takes `claude-opus-5-5`.